# Briefing: Design Tokens and Data Limits in /build-dashboard

**Subject.** The build-dashboard skill is part of Anthropic's Data Analyst plugin in the GitHub repository anthropics/knowledge-work-plugins. It generates a self-contained HTML dashboard that opens in a browser.

**How the styling is organized.** Shared values are declared once as CSS custom properties on `:root` and read elsewhere through `var(--name)`. The declarations cover background layers, text colors, accent colors for data, status colors and spacing.

**Palette for data.** There are six accents. `--color-1` is #4C72B0, `--color-2` is #DD8452, `--color-3` is #55A868, `--color-4` is #C44E52, `--color-5` is #8172B3 and `--color-6` is #937860.

**Spacing and cards.** The spacing group holds `--gap: 16px` and `--radius: 8px`. KPI cards (the headline-number boxes), chart containers and the table section all look alike, because each has a white background and these declarations:

```css
border-radius: var(--radius);
padding: 20px 24px;
box-shadow: 0 1px 3px rgba(0, 0, 0, 0.08);
```

**Limits on embedded data.** The skill's guidelines set four tiers by row count. Pre-aggregating means summarizing the data before it goes into the file.

| Rows | What the guidelines say |
|---|---|
| Under 1,000 | Embed directly in the HTML, with full interactivity |
| 1,000 to 10,000 | Embed in the HTML; charts may need pre-aggregation |
| 10,000 to 100,000 | Pre-aggregate server-side and embed only the aggregates |
| Over 100,000 | Not suitable for a client-side dashboard; use a BI tool or paginate |

A 50,000-row dataset falls in the third tier, so its raw rows stay out of the file.